**Having key metrics arrive on a schedule**

Teams that check the same figure every week, or want a chart waiting each morning, can have the data warehouse query run and the chart posted on that schedule instead of asking each time. Claude Tag, once connected to the warehouse, does both steps on a recurring basis. Scheduled work of this kind is called a routine.